**What does a tightly scoped `match` block look like for Google Cloud Workload Identity Federation with the Claude API?**

A federation rule's `match` block decides which Google-signed identity tokens may be exchanged for a Claude API access token, so keep it at the narrowest scope your use case allows. Four things get pinned: the exact `sub` (the service account's full numeric unique ID, never a `subject_prefix`), the `email` claim, the `audience` you request from the metadata server, and, on GKE, the project. The first three look like this:

```json
"match": {
  "audience": "https://api.anthropic.com",
  "claims": {
    "sub": "104892101234567890123",
    "email": "inference-worker@my-project.iam.gserviceaccount.com"
  }
}
```

For GKE workloads with `format=full` tokens, also add a `condition` such as `claims.google.compute_engine.project_id == "my-project"`, which limits the rule to that project's nodes.